**How to Turn an Old Deck into a Tracked Web Page with Docfarm**

Docfarm, a plugin in the Claude marketplace, can take a static file and replace it with a live link. These steps follow the capabilities that its listing describes.

1. **Rebuild the file.** Start from an existing PowerPoint (PPTX) or PDF file. Docfarm's listing says it rebuilds such files into interactive web pages, delivered as links that work across multiple devices, and that this happens right inside the Claude chat.

2. **Get a score before sending.** Docfarm scores the document and offers targeted suggestions on three things: design, content and storyline. The listing describes the aim as taking an artifact "from a D into an A+."

3. **Decide on protection.** Two options are listed. You can set a password on the document, or you can require readers to give their names.

4. **Share the link and watch engagement.** Once the link is out, Docfarm shows who opens it, the total number of page views, and how much time readers spend on each section.

5. **Revise in place.** When something needs to change, edit the hosted document inside Claude. The listing says such edits push live updates instantly.